# The Zoom QSS Endpoint Inventory in the Zoom Plugin for Claude

The GitHub repository anthropics/knowledge-work-plugins contains a partner-built Zoom plugin, a Claude plugin for planning, building and debugging Zoom integrations. Among its reference files is `skills/rest-api/references/qss.md`, which describes itself as the authoritative endpoint inventory for the Zoom QSS API. An endpoint inventory is a list of the HTTP methods and paths that an API offers. This one mirrors the official Zoom API Hub OpenAPI document for the QSS product area, and its methods and paths are generated from the `paths` object in that document.

The file names its upstream origin directly. The canonical OpenAPI JSON is at https://developers.zoom.us/api-hub/qss/methods/endpoints.json, and the base URL for the API is `https://api.zoom.us/v2`. For authentication details, it points to a neighboring file, `authentication.md`.

The inventory is small. It counts 3 endpoint operations on 3 path templates, a path template being a path with a placeholder such as `{meetingId}`. All three operations are GET requests, and each one lists a QoS Summary. They are sorted under 2 tags, the labels that group related operations:

| Tag | Operations |
|---|---|
| Dashboards | 2 |
| Video SDK Sessions | 1 |

The file also sets out a division of labor inside the rest-api skill. It is meant for endpoint discovery and inventory. The skill's `examples/` directory has a different job, which is to show orchestration patterns, and the reference says not to treat that directory as the canonical source of path names.